Connecting to `launch.smarthealthit.org` with no auth takes only the plain `/v/r4/fhir` URL. Doing a SMART login there takes more, since a sim-encoded `iss` has to be copied from that site's launcher UI. Both conditions are documented as a limitation of mcp-server-fhir, the local stdio MCP server for FHIR R4 data that ships in the `healthcare` plugin of anthropics/healthcare.